Every Messages API parameter, not just a subset of them, is available to a developer who wants to experiment inside Anthropic's Claude Console before writing code. The tool that offers this coverage is Playground, which carried the name Workbench until Anthropic renamed it. Anthropic's changelog puts the claim this way: "Playground supports every Messages API parameter."